Priya maintains a nightly code audit built on the Claude Agent SDK in Python. After she moves it to Claude Opus 5, one prompt fans out into far more helper agents than before.

Claude Opus 5 delegates to subagents (separate agent instances that handle subtasks) more readily than earlier models, so the subagent limits matter most on Opus 5 queries. There are three. `CLAUDE_CODE_MAX_SUBAGENT_SPAWN_DEPTH` caps nesting (default `3` layers), `CLAUDE_CODE_MAX_CONCURRENT_SUBAGENTS` caps how many run at once (default up to `64`), and `max_budget_usd` (`maxBudgetUsd` in TypeScript) caps the query's spend, with no limit by default.

```python
options = ClaudeAgentOptions(
    allowed_tools=["Read", "Grep", "Glob", "Agent"],
    env={
        "CLAUDE_CODE_MAX_SUBAGENT_SPAWN_DEPTH": "1",
        "CLAUDE_CODE_MAX_CONCURRENT_SUBAGENTS": "5",
    },
    max_budget_usd=5.0,
)
```

These limits apply as described from Python SDK v0.2.127 and TypeScript SDK v0.3.219, which bundle Claude Code v2.1.219 or later. On earlier releases some are missing or default differently, so Priya should upgrade before relying on them.